After rolling out several skills and plugins for Claude to her marketing colleagues, an internal enablement specialist is asked which ones people use and what they cost. She can get the numbers from the Claude Enterprise Analytics API, the programmatic route to an organization's Claude usage and cost data.

Skills report their own usage and cost through the API, which covers the question of how much they are used and what is spent on them. For plugins, Anthropic announced new endpoints on July 2, 2026 that track plugin adoption. New endpoints announced the same day track artifact creation as well. With help from IT, she can pull those metrics into the reporting system the company already uses and show adoption and cost with data.